**Q: In Claude Approvals, our lead closed every Important finding from Code Review, yet `claude/code_review` still reads `fail`. I thought only the files with findings mattered?**

A failed `claude/code_review` is one answer for the whole pull request. Check every changed file under a rule that compares it, as in `claude/code_review = pass`.

The `findings` lists in `.claude/approvals.yml` say who may close findings. If every such file's lists admit the person who resolves, the review can read `pass`, with no new review, once every Important finding is closed. If one file's lists don't admit that person, or the file has `nobody` or no list, their resolve leaves the review `fail`.

Write a list for that file that admits your lead. Keep it short: listed users can pass a failed review with nothing fixed.